**Work too large or long-running for subagents**

Some jobs in Claude Code exceed what one context window holds, and others have to continue running side by side. Subagents, the assistants Claude delegates to inside a single session, are not the recommended fit in either situation, and their results all come back into the one main conversation. Run such work in separate sessions, and let Claude hand findings from one session to another.